An edge case, in the vocabulary of the anthropics/agent-sdk-workshop repo for the Python Claude Agent SDK, is a scenario where the obvious move is wrong. Designing one is the fourth step of adding a breakout, the kind of exercise where attendees assemble an agent from pre-built tools and sub-agents. The customer-support breakout's case T-1050 is an existing example: a customer asks for a refund of a "duplicate charge", but the account is past-due, so both charges (catch-up and current) are legitimate. A prompt that has the agent verify before acting produces the correct explanation.